**Before we commit to managing Claude's Slack plugins over the API instead of by hand, what should the design review flag?**

Put two items on the agenda. Both apply to Claude Tag Bundles, which give Claude tools in Slack, when you manage their plugins through the Claude Tag API (beta, Claude Enterprise organizations only).

First, a key can add code to Claude's sessions. An Enterprise Admin API key needs nothing beyond `write:claude_tag` to add a plugin, and the plugin's hooks and MCP servers then run in sessions that use the Bundle. Limit who holds such a key.

Second, some organizations can't add plugins. These are the organizations with restricted changes, a group that includes those storing data outside the US. Check whether yours belongs to it before building anything.